**Loop throttling in Claude Code cross-session messaging**

Loop throttling is how Claude Code restrains message loops in cross-session messaging, the feature that delivers text from one session to another. It operates in the receiving session. There, Claude Code rate-limits repeated messages for each sender, and it drops identical repeats that arrive within a short window. Throttling does not catch every loop: two sessions on the same machine that reply slowly enough not to be throttled can keep exchanging messages without a prompt from the user.